The Intercom connector is a listing in the Claude marketplace on claude.com. Its one-line description reads "Access to Intercom data for better customer insights," and the page carries an "Add to Claude" option, which opens in a new tab. The connector is built around the Intercom MCP Server, which the listing describes as a way for AI tools to reach the customer data held in Intercom.